**Q: I've run enough projects to know my two or three big unknowns. I assume the Bio-Research plugin's risk skill just wants those?**

It wants far more than that. In Phase 2, Comprehensive Assumption Listing, the Risk Assessment and Assumption Analysis skill in Anthropic's Bio-Research plugin instructs Claude to work with you to list every assumption the project makes, from inception through conclusion. The assumptions fall into two categories. Type A holds assumptions about biological reality, and Type B holds assumptions about technical capability. Your scariest assumption does come up earlier, in Phase 1, as part of your initial sense of the risk, but the Phase 2 list is supposed to be complete.